**Designing an activity view for Claude Managed Agents sessions with async tools**

A dashboard that displays a session's events has to respect what those events can and cannot tell you. The guidelines below cover Claude Managed Agents sessions with async tools (beta, select models), where the agent calls tools by writing short scripts and continues working while the calls run.

**Reuse your event types.** A tool call that runs emits the same types of events as it would in any other session, so existing rendering for calls and results still applies.

**Drop the adjacency assumption.** Order is what changes. Suppose the agent starts a slow report query and then answers a user's question. The events for that reply can land between the query's call and its result. A view that pairs each call with the next event will show the wrong match.

**Leave out a "script" panel.** No event shows a script or its output. The tool's result goes to the script that called it, and the agent reads whatever the script outputs, so your view cannot display the exact text that the agent read.

**Put calls that wait on you at the top.** A call *waits on you* while it needs a confirmation or a result from your application or, in a self-hosted sandbox, from your worker. Your client has to answer each one when its event arrives, and an existing client may need changes for that.

**Don't label running calls as unlimited.** Time limits survive the switch to async tools. Every call keeps its limit, except calls that run as MCP Tasks.